Mei maintains a grading helper for an online course. At the end of each week it submits all student essays to Claude together. Her wrapper treats every status 429 the same way: it waits, resends, and records nothing else. After a failed weekend run, she cannot tell why the submissions were refused.

The helper creates a Message Batch, a set of Messages API requests processed together, with `POST /v1/messages/batches` on the Claude API. This endpoint can return HTTP status 429 with the error code `enforced_spend_limit_reached`. The code is the value of `error.details.error_code` in the response body.

Mei should parse the body before deciding what to do and give `enforced_spend_limit_reached` its own log line and notification. Since the general HTTP errors that apply to any method can also come back, her wrapper should handle responses without that code as well.